How Claude Desktop gets updated depends on how it was installed and managed. A copy from the Microsoft Store updates through the Store. In an organization that has turned off auto-updates, the update comes from the administrator, and the app hides its update menu item. Otherwise, open the **Claude** menu on macOS or the **Help** menu on Windows and select **Check for Updates…**.